**Resumable Messages can't rescue a turn's first request**

Resumable Messages, a Claude Platform beta, resumes a turn with a token that is delivered only at the end of a response. That timing sets a limit. If the connection drops during the first request of a turn, no token has arrived, so there is nothing to resume with. Use the error recovery steps for streaming messages in that case.